An auditor tracing an action taken through a Slack channel's Claude Tag connections will find it attributed to Claude Tag, not to the person who asked. Shared channel work never borrows the requester's access. Slack activity comes from the Claude app, code activity from the Claude GitHub App, and activity in any other tool from the service account that you provisioned there. Because of this default of acting under its own service accounts, the time to apply least privilege is when you connect a tool.